# Pulling a large export through `bash` in Claude Managed Agents

Suppose an agent in a cloud environment must analyze an order export from an HTTP service. Two platform behaviors shape the job: how the request authenticates, and how a long response reaches the agent.

The service takes a bearer key, so the developer stores it in a vault (Anthropic's managed credential store) as an `environment_variable` credential whose `secret_name` is `ORDERS_API_KEY`, with the service among its allowed hosts. The agent runs:

```bash
curl -H "Authorization: Bearer $ORDERS_API_KEY" https://api.example.com/export
```

This credential type is built for CLIs, SDKs and `curl` calls that authenticate through an environment variable. The condition is that the client sends the secret verbatim, which this header does. The same setup is unavailable in a self-hosted sandbox, where `environment_variable` is not yet supported.

The export prints 320,000 characters. Any tool result longer than 100,000 characters is offloaded automatically to a file in the sandbox, and no setting has to be turned on. The rule is the same for built-in agent tools such as `bash` and for MCP tools. The figure corresponds to roughly 25,000 tokens, but the threshold itself is measured in characters, so a token estimate does not tell you exactly which results cross it.

In place of the full export, the agent receives a truncated preview along with the file's path. To see the rows beyond the preview, it opens that path with the `read` tool from `agent_toolset_20260401`. An export of 80,000 characters would stay below the threshold and would not be offloaded.